**Q: I supplied my own protocol template to the clinical-trial-protocol skill. Am I right that `template_source` is only informational, and the real path lives somewhere else?**

Yes. Both fields sit in `waypoints/intervention_metadata.json`, which Step 3 of the clinical-trial-protocol skill (Anthropic's anthropics/healthcare repository) reads before writing the intervention sections. The `protocol_template` field stores the path to the template file, and that path can be either `assets/[name].md` or a user-provided path. Claude reads the file at that location, focusing on Sections 6-7.

The `template_source` field records the template's origin as either `"directory"` or `"user_provided"`. Its stated use is logging and debugging only.